How many Zoom API requests per second an integration may send depends on both the account's plan and the kind of call, according to the partner-built Zoom plugin for Claude and its meeting-automation guide in anthropics/knowledge-work-plugins. A Pro plan gets 30 per second for one type and 10 per second for the other, while Business+ gets 80 and 40 per second respectively. The higher figure in each pair belongs to the row "API calls (Light)", and the lower one to "API calls (Heavy)".